On-call alerts for a language-learning app lump together every failed retry to a backup Claude model. The engineer can't tell whether the token passed from the refusal was at fault or the backup model rejected the request itself.

Fallback credit (beta, header `fallback-credit-2026-07-01`) makes the distinction visible in the message. Every token error starts with `fallback_credit_token:`, as in this one:

```text
fallback_credit_token: has expired; retry without it
```

A 400 error without that prefix is the fallback model's own validation. Token errors are 400 `invalid_request_error` responses unless documented otherwise. One exception is `fallback_credit_token: redemption temporarily unavailable`, a 529 `overloaded_error`, which calls for sending the same request with the same token within the 5 minutes.

The engineer splits the alerts by checking the start of the message, since a 400 status alone doesn't separate the two groups.